**Delete Spend Limit response**

The Claude API's beta Delete Spend Limit endpoint (`DELETE /v1/organizations/spend_limits/{spend_limit_id}`) answers a successful call with HTTP 200 and a JSON object of three fields. `type` is always `"spend_limit_deleted"`. `spend_limit_id` is a string with the ID of the deleted spend limit. `id` is a deprecated string that has the same value as `spend_limit_id`. The example body uses placeholder values:

```json
{
  "id": "id",
  "spend_limit_id": "spend_limit_id",
  "type": "spend_limit_deleted"
}
```